**Reading large batch results in Python without loading them whole**

*Experienced Python dev, big Claude Message Batch. What's the idiomatic way to walk the results and branch on outcome while keeping memory low?*

Iterate over `client.messages.batches.results(...)` in the Python SDK. It streams the results file from the Message Batches API in memory-efficient chunks and hands you one result at a time. Match on the type of `result.result`, and use `result.custom_id`, the identifier you assigned at creation, to know which request you're looking at:

```python
client = anthropic.Anthropic()

for result in client.messages.batches.results(
    "msgbatch_01HkcTjaV5uDC8jWR4ZsDV8d",
):
    outcome = result.result
    match outcome.type:
        case "succeeded":
            print(f"Success! {result.custom_id}")
        case "errored":
            print(f"Error {result.custom_id}")
        case "expired":
            print(f"Request expired {result.custom_id}")
```

A fourth result type, `canceled`, also exists, so add a case for it if you cancel batches.